**Self-hosted Agent Proxy: data that sessions can send out**

The self-hosted Agent Proxy (public beta) forwards allowed requests from Claude Code sessions in a self-hosted environment. A session behind it can send anything it has read, such as your code or an API response, to any host it can reach, including every host that your Claude Tag bundles (named sets of access) allow. Allow only the hosts, methods, and paths that sessions need. Some Anthropic hosts are allowed by default, and you can block requests to them. A request hook can block requests by their content, within the hook's limits.